# Two engineers talk through account housekeeping

Mara and Devin maintain an app that bills Claude API usage to customers through Linked billing, which is part of the Claude Platform OAuth beta.

**Mara:** Our contact at Fabrikam resigned. She approved our app. Do we need a new approval?

**Devin:** No. The connection is held by Fabrikam's Claude organization, so her departure leaves it in place. Anyone there with the Admin or Billing role can manage it on the Linked platforms page in their Claude Console.

**Mara:** So removing a person never breaks a link?

**Devin:** One removal on our side does. If we take a test user off our app's **Test users** list, the connection that user approved ends, and Anthropic doesn't email the customer.

**Mara:** I also wanted to delete the old staging app.

**Devin:** See who is linked to it first. Deleting an app ends all of its connections at the same moment, and none of those customers get an email.

**Mara:** Then the notice has to come from us.

**Devin:** Whenever we unlink someone, yes. Even for events that do send email, Anthropic doesn't guarantee that it's sent or delivered. For the same reason, we shouldn't rely on email to tell people that they're linked.

**Mara:** And if Fabrikam's new Admin unlinks us?

**Devin:** We get no webhook event and no email. We have to check link status ourselves, so we need to agree on how often that check runs.